# Design note: Claude Code plugins on a fleet with no outbound git access

**Constraint.** Our machines can't reach a git host, so Claude Code can't clone plugin marketplaces (the catalogs it installs plugins from) on them.

**Design.** We combine three things:

1. A seed, which is a plugins directory pre-populated at build time that `CLAUDE_CODE_PLUGIN_SEED_DIR` points to. Claude Code registers the seed's marketplaces when it starts and loads plugin caches directly from the directory without cloning. Seeds are meant for container images and CI runners that can't clone at runtime, and they also cover users who lack a git-host account.
2. Marketplace sources of type `directory` or `file` on a shared mount.
3. `CLAUDE_CODE_DISABLE_NONESSENTIAL_TRAFFIC=1`, which turns off plugin auto-update as well.

**Consequences of a read-only seed.** Claude Code never writes to a seed, and it forces `autoUpdate` off for seed marketplaces. Running `claude plugin marketplace update <name>` on a seed marketplace fails, and so does `remove` without `--scope`; the error message names the seed directory. A user who doesn't want a seed plugin that the repository's settings enable should run `claude plugin disable` instead of trying to remove the marketplace.

**Rules for the seed build.** Whenever user or managed settings declare a seed marketplace's name under `extraKnownMarketplaces`, the seed has to be built from the source and `ref` declared there. Seeding also gives no exemption from policy. The managed `strictKnownMarketplaces` allowlist and `blockedMarketplaces` blocklist, which decide where plugins may come from, check the source recorded for a seed marketplace. The source we build the seed from must therefore be allowed by our policy.